"Agent must be a non-empty Agent ID or agent_reference" is the 400 message that the road trip planner's model picker can return; the older wording is "Extra inputs are not permitted". Either text means the organization's gate is not open yet, so the request's selector is turned away as an agent shape the API doesn't know. Sticking with the default model is the quickstart's workaround until enrollment in the Claude Managed Agents update. The gated selector is `agent_with_overrides`.